**I grepped the proxy log of our Claude Enterprise MCP tunnel on Docker Compose and got a bunch of "request completed" lines. We have a few MCP servers behind it, so how do I tell which line is mine, and what do I read in it?**

Two fields in the `mcp-proxy` log answer that. `request_host` holds the connector's hostname, so pick the line whose value matches your connector. For a connector URL such as `https://docs.abc123.tunnel.anthropic.com/mcp`, the hostname is `docs.abc123.tunnel.anthropic.com`. On that line, `status` holds the response that your MCP server gave. A `200` or `202` at the time of the test request shows a working tunnel.